HTTP statuses 529 and 400 divide the compaction-related errors that a Claude API token count (`POST /v1/messages/count_tokens`) can produce. With a 529, the compaction code found in the body's `error.details.error_code` field is `compaction_unavailable`. With a 400, a compaction error carries one of six other codes: `compaction_tool_changes_mismatch`, `compaction_signature_invalid`, `compaction_nothing_to_summarize`, `compaction_content_mismatch`, `compaction_block_misplaced` or `compaction_block_ambiguous`.